The link made for Enterprise Frontier Safeguards (EFS, in beta) between an internal organization and the organization carrying customers' Claude traffic has two lasting effects. First, it can't be undone, whether the internal organization for staff was newly created or already existed. Second, changes in the Verification Portal can then be made only by a person who is an admin of all the linked organizations.